Seeing what has been published on Anthropic's free learning site, academy.claude.com, calls for a listing, and Claude has a read-only tool for producing one. Individual lessons are left out of that listing unless they are requested. Among the four tools of the Claude Academy connector, the one with this role is `list_content`.